**Q: What exactly do I write in the `type` field for Claude's tool search? I've seen two long strings and I'm not sure which is which.**

Two type strings exist, one per variant of the tool search tool in the Claude API:

```json
{
  "type": "tool_search_tool_regex_20251119",
  "name": "tool_search_tool_regex"
}
```

```json
{
  "type": "tool_search_tool_bm25_20251119",
  "name": "tool_search_tool_bm25"
}
```

What separates them is how Claude expresses a search of your tool catalog. Under `tool_search_tool_regex_20251119`, Claude constructs regex patterns. Under `tool_search_tool_bm25_20251119`, it writes natural language queries. Model support won't decide it for you, since the regex variant and the BM25 variant are both available on Claude 4.5 and later models. The entry goes in your request's `tools` list.